`fallbacks`, the server-side fallback setting, takes two forms on the first-party Claude API, where it is in beta. The value `"default"` requires `server-side-fallback-2026-07-01`. The array form works with that beta or with `server-side-fallback-2026-06-01`. Three platforms do not support it: Amazon Bedrock, Vertex AI and Microsoft Foundry. Claude Platform on AWS is unconfirmed, since the docs page does not name it, and the SDK middleware is the approach to use there.